**Is a lower bug-detection score a sign of a weaker model?**

Probably not, if the score comes from running Claude Sonnet 5 through a review setup that was tuned for a previous model. Such a setup might at first catch a smaller fraction of the known bugs (lower recall) even while its reports are more often right (higher precision, which is the typical pattern). Since Claude Sonnet 5 is better at finding bugs underneath, the drop most likely traces to the harness, meaning the review prompts and pipeline, and not to a capability regression.